**Q: Can I use my own sandbox with Claude Managed Agents from Ruby? And if so, does memory work there?**

Both are supported, starting from different versions of the Anthropic Ruby SDK. Version 1.42.0, released on 2026-05-19, added support for self-hosted sandboxes in Claude Managed Agents and included sandbox helpers.

Memory for those sandboxes came three months later. Version 1.65.0 (2026-08-19) added self-hosted sandbox memory, and the same release added Managed Agents web search config. Versions 1.42.0 through 1.64.0 support self-hosted sandboxes but predate self-hosted sandbox memory, so use 1.65.0 or later if you want the two together. Version 1.64.0 carries the same release date as 1.65.0, so check the version number rather than the date.